**Claude's Microsoft 365 reach follows each member's access (Claude for Government)**

If a Claude for Government member cannot open something in Microsoft 365, Claude cannot reach it on that member's behalf either. The connection is made person by person: every member uses their own work account to link Microsoft 365 from Claude Desktop, after the administrator has finished the setup. This per-member scope is how the Microsoft 365 connector operates.